**Q: TikTok Pixel and Events API numbers don't match. Which skill in the TikTok Ads Optimizer plugin?**

Use `tiktok-ads-conversion-qa`. It belongs to TikTok Ads Optimizer - Automations.app, a plugin in the Claude marketplace on claude.com, and its listed purpose includes diagnosing Pixel/Events API discrepancies, which is the mismatch you describe. The same skill diagnoses three related areas: browser/server conversion events, deduplication and attribution. If you suspect that the gap involves how browser and server events are deduplicated or attributed, those checks fall within this skill's scope. It is one of the plugin's 11 agent skills, which the listing describes as read-only.